Six types of sales call each have their own goal and prep steps in the Common Room plugin, a partner-built plugin that connects Claude to Common Room's MCP server. The six are Discovery, Demo, Expansion, Renewal/Retention, the Quarterly Business Review (QBR) and the Save/Risk call. The document that lays them out is titled "Call Types — Prep Guide", and it serves as a reference file for the plugin's call-prep skill in the anthropics/knowledge-work-plugins repository on GitHub.